**Version and project prerequisites for Claude Models on Google Cloud (Anthropic managed)**

Claude Models on Google Cloud (Anthropic managed) can be connected to Claude Desktop on 3P (third-party inference) once a Google Cloud project is set up for the service and each device runs Claude Desktop 19.9903.0 or later. In-app Google sign-in, one of the authentication methods, has a higher minimum of 19.28495.1. Update every device to 19.28495.1 or later before deploying that method.